**Reference sheet: the tools of Prophecy DataGPT**

Prophecy says that its Claude plugin, Prophecy DataGPT, does the pulling, cleaning and joining of messy data across systems that stands behind an answer. It claims to cover that work end to end, from raw data through finished analysis and reports, inside the conversation. The plugin's marketplace listing names the tools below, grouped here by the words in their names.

Tools whose names begin with `prophecy_databox`, ten in all:

- `prophecy_databox`
- `prophecy_databox_list`, `prophecy_databox_search`, `prophecy_databox_preview_file`
- `prophecy_databox_upload_file`, `prophecy_databox_download_file`
- `prophecy_databox_copy`, `prophecy_databox_move`
- `prophecy_databox_create_folder`, `prophecy_databox_delete`

Tools with "analysis" in the name:

- `prophecy_analysis`, `prophecy_analysis_sources`
- `prophecy_create_analysis`, `prophecy_delete_analysis`

Other tools named with "create":

- `prophecy_create_project`, `prophecy_create_pipeline`, `prophecy_create_tables_from_gem`

Tools named with "ai":

- `prophecy_ai`, `prophecy_ai_wait`

Remaining tools:

- `prophecy_add_connection`, `prophecy_attach_fabric`
- `prophecy_analyze_excel`, `prophecy_audit_chart`, `prophecy_branches`

Prophecy's suggested way of working with DataGPT is to ask in plain language. Its example question is "Which regions are behind on pipeline this quarter?" For that question, Prophecy says, the plugin pulls CRM exports and warehouse tables, cleans and matches records, applies the user's rules, and returns the answer along with its visual workflow. The user may then look into any step, open the code, or describe a change in words.